The retention period of the Activity Feed, the event log in Anthropic's Compliance API, is separate from the policy that governs content. The feed keeps 6 years of organization activity regardless of that policy. Chat, file, and project content instead follows the retention rules configured for the organization, and the default for those rules is indefinite. A user who deletes content removes it sooner than the rules would.